A mattress retailer ends his ad on the presenter lying down, fully relaxed, and the final clip comes back with no movement. The QuickDesign skill's UGC video pipeline (anthropics/claude-plugins-community repository) calls this a "still life" reference and warns against using one for the closer, the last segment. If the reference image shows the subject already in the final pose, such as lying down, fully relaxed or with hands at sides, Seedance 2.0 reference-to-video has nowhere to go and produces 11 seconds of frozen output. The fix has two parts. He should supply an action-loaded reference that catches the subject mid-gesture, and write the prompt's action line with motion verbs. Together these give the closer life. Those verbs describe what the subject does; the pipeline separately says to keep camera-motion verbs out of segment prompts.